**Underspecified prompts across turns in Claude Sonnet 5 coding work**

An underspecified prompt leaves out details that the task depends on. When an ambiguous or underspecified coding task reaches Claude Sonnet 5 progressively over multiple user turns, token efficiency tends to be relatively lower, and performance sometimes is too. The alternative is a description given upfront that is well specified, clear and accurate. It can help maximize the model's autonomy and intelligence while minimizing the extra tokens used after user turns.